Look for `refresh_token` in the response to the code exchange, Step 3 of Sign in with Claude (beta), where your back end sends the authorization code and code verifier to `auth.claude.com`. The response adds this field for an app that has **Offline access** turned on and requested the `offline_access` scope. Hold on to it until Step 5, where you create or link the account. Save it there with the user's `sub` from the ID token, replacing any refresh token that you stored for that user before.